To control where Claude Desktop's inference goes, which models it lists, or where its OTLP telemetry is relayed through a Claude apps gateway, edit the top-level sections of `gateway.yaml`: `upstreams`, `models`, and `telemetry.forward_to`. The gateway works out those three Claude Desktop keys on its own, so writing them in a managed policy's `desktop` block stops it from booting. Two other mistakes in that block have the same result: using a legacy alias in place of a current key name, and giving a recognized key a value, such as an empty one, that Claude Desktop would reject or silently drop.